**I'd like to get our org access to Enterprise Frontier Safeguards just to look around, then back out if we don't like it. Harmless?**

It isn't free of side effects, and you can't back out alone. Getting access to Enterprise Frontier Safeguards (EFS, in beta on Claude Platform) turns on the Compliance API for your organization. To remove the organization's access later, you have to contact your Anthropic account team, because you can't undo it yourself.

Your workspaces don't start using EFS at that point, though. Getting access doesn't turn EFS on for any workspace. An Organization Admin does that as a separate step in the Claude Console, for each workspace that should use it.